`agent-memory-2026-07-22` is the `anthropic-beta` value that the example requests for the Claude API's beta Delete a Memory endpoint send. Alongside it they set `anthropic-version` to `2026-10-21`. The pair appears in the curl examples for `api.anthropic.com`, for Claude Platform on AWS and for Google Cloud (Anthropic managed), written like this:

```bash
-H 'anthropic-version: 2026-10-21' \
-H 'anthropic-beta: agent-memory-2026-07-22' \
```